"Execute & Measure" is the final phase, Days 61-100, of the 100-day post-close plan in the value-creation-plan skill, which sits in the private-equity plugin of Anthropic's anthropics/financial-services repository. It has four items: first results from quick-win initiatives, the first board meeting with operating metrics, a progress report on each value creation lever, and adjusting the plan based on early learnings.